**`cwd` option (Claude Agent SDK for Python)**

`cwd` sets the working directory in the Claude Agent SDK for Python. It belongs to `ClaudeAgentOptions`, the object that carries the SDK's settings, and it takes either of two value types: a plain string or a `Path` from Python's `pathlib` module. The string form looks like this:

```python
options = ClaudeAgentOptions(
    cwd="/path/to/project"
)
```

Writing `Path("/path/to/project")` in the same place is equally valid.